A data manager is building the form that sites will fill in whenever a participant has a health problem, and needs the list of fields. Anthropic's clinical trial protocol skill names nine items to document for each adverse event (AE). The AE term starts in the participant's own words and is then translated into medical terminology. The start date is when it first occurred or was observed, and the stop date is when it resolved or stabilized. Severity is a grade from 1 to 5 on CTCAE, the Common Terminology Criteria for Adverse Events. Seriousness is a yes or no on serious adverse event criteria. Relationship is Not Related, Unlikely, Possible, Probable or Definite. The form also records action taken (such as intervention held, dose reduced, discontinued or none), outcome (resolved, resolved with sequelae, ongoing or fatal), and treatment given for the AE.